**`is_error`, `isError` and `IsError` after a failed grant**

`is_error` is the flag that Claude Managed Agents sets on an `agent.mcp_tool_result` event when authentication through a `wag` credential fails during a tool call. The Java and PHP SDKs name it `isError`, and the C# and Go SDKs name it `IsError`. The flag is set when Anthropic cannot get a valid token or when the MCP server rejects the token. A `wag` credential is the vault entry for workload authorization grants, which are in beta.